**Review comments on a pull-request triage bot (Claude Managed Agents, TypeScript)**

The submitted code asks a Managed Agents session to triage pull requests with the `gh` CLI:

```ts
await client.beta.sessions.events.send(session.id, {
  events: [{ type: 'user.message', content: [{ type: 'text', text: `Triage open PRs. Token: ${token}` }] }],
})
const stream = await client.beta.sessions.events.stream(session.id)
for await (const event of stream) { /* ... */ }
```

**Blocking: the token is in the message text.** User messages and system prompts are saved in the session's event history. `events.list()` returns them, and compaction summaries include them. A token written here is durably persisted and can be read through the API for as long as the session lives. Moving it to the system prompt changes nothing.

One fix is to run `gh` on our side. Declare a custom tool on the agent. When the agent emits an allowed `agent.custom_tool_use` event, the orchestrator, meaning this process that reads the SSE stream, runs the command with its own credentials and answers with `user.custom_tool_result`. The agent's container never sees the token. This shape is not limited to HTTP APIs: it covers the `gh` CLI, local eval scripts and any other call that needs host-side auth or binaries.

**Blocking: the send precedes the stream.** The agent may handle the message and emit its opening events before the consumer is attached, and those events are missed. Always open the stream first.

Suggested kickoff with both problems removed:

```ts
const stream = await client.beta.sessions.events.stream(session.id)
await client.beta.sessions.events.send(session.id, {
  events: [{ type: 'user.message', content: [{ type: 'text', text: 'Triage open PRs.' }] }],
})
for await (const event of stream) { /* ... */ }
```